**"Touching the held-out set"**

"Touching the held-out set" is the error of letting an eval's test cases leak into tuning. It applies to hill-climbing, the loop in which a Claude-powered app is run against a fixed eval, changed, and run again. The analyzer, which studies failures and proposes changes, reads train transcripts only. Test transcripts stay closed, and nothing in a test case may shape a proposed change. The headline number is then taken from the test set. That wall between the two splits is what makes the result credible, since nothing else separates a real improvement from an overfit one.